Two causes can keep a work item's per-session `secret` from a self-hosted Claude Managed Agents (beta) worker: code that fails to pass it along, or an organization without memory stores on self-hosted sandboxes enabled. The fix is to forward the secret, and support is the next step when a single process both polls and runs sessions yet the problem continues. The symptom is a failed work item plus the log text `the work item carried no sessions token`, or `ErrSessionMemoryNoToken` in Go.